**Is there any way to get rid of old Claude Tag sessions, or do they just pile up forever?**

Enterprise organizations can delete them. Anthropic announced on December 4, 2026 that Claude Tag sessions can now be removed together with their transcripts, so an organization keeps only what it needs. There are two routes. The first is automatic: an organization sets a period of inactivity, and sessions that stay inactive longer than that can be deleted. The second is manual and handles one session at a time, through a Compliance API endpoint that was in beta at the time of the announcement. The capability was announced for Enterprise accounts and is aimed at IT staff and admins.